A ceramicist who sells online posts whenever she remembers to, with no idea which hours suit her followers. During firing weeks her accounts go quiet altogether.

The Orshot connector extends Claude beyond generating images and video from templates into social publishing. Claude can draft, schedule and publish social posts. It can learn the best time to post from her own engagement data, so the timing reflects her audience. It can also read back reach and engagement analytics.

For the quiet weeks, Claude can build and run automation workflows that keep producing content on a schedule. In practice, she connects Orshot, asks Claude for her best posting time, has it draft and schedule posts, and later asks for the reach and engagement numbers. She can then request a workflow for recurring content.